A support-tools developer wants to save only the captions and chat from her team's Zoom training calls. Messages are streaming in from Zoom, each tagged with a number, and she needs to tell the text from the sound and pictures.

Each kind of data in Zoom RTMS has its own `msg_type`. The Zoom plugin's RTMS connection architecture reference (partner-built, in anthropics/knowledge-work-plugins) lists what the media server sends over the media WebSocket: Audio Data is msg_type 14, Video Data is 15, Screen Share Data is 16, Transcript Data is 17 and Chat Data is 18.

She routes 17 and 18 to storage and skips 14, 15 and 16. Her filter should still catch msg_type 12, the Keep Alive Request, which also arrives on the media connection and needs a msg_type 13 reply.